Reviewing a colleague's draft, a biostatistician notices that the only stated ground for ending the trial early is harm to patients. She wonders whether good results or poor data could also count.

Both can, according to the example text on study discontinuation in the FDA protocol template of the clinical-trial-protocol skill, from Anthropic's anthropics/healthcare repository. Circumstances that may warrant termination or suspension "include, but are not limited to" these six:

- Determination of unexpected, significant, or unacceptable risk to participants
- Demonstration of efficacy that would warrant stopping
- Insufficient compliance to protocol requirements
- Data that are not sufficiently complete and/or evaluable
- Determination that the primary endpoint has been met
- Determination of futility

Because the list is non-exhaustive and offered as a guide to customize, she can keep the items that fit the study and add others.